**Q: Can I read the actual code of the Swift package that connects Claude to Apple's framework, and see whether others have reported the problem I'm hitting?**

Yes to both. The `ClaudeForFoundationModels` repository at https://github.com/anthropics/ClaudeForFoundationModels holds the source code of Claude for Foundation Models, a runnable example and the issue tracker. It is also the URL you install the beta package from in `Package.swift`:

```swift
dependencies: [
  .package(url: "https://github.com/anthropics/ClaudeForFoundationModels.git", from: "0.1.0")
]
```

If your problem is not already in the tracker, bug reports are welcome there as GitHub issues. Building with the package needs Xcode 27 (beta) and an OS 27 beta release of iOS, macOS, visionOS or watchOS.